**Knowing when to refresh stored session tags**

Stored copies of remote session tags can go stale if a Claude Enterprise integration relies on `updated_at` polling, which may overlook a tag edit. The Claude Compliance API Activity Feed has a signal for it, though with key IDs only, so key text and values must be read elsewhere, such as `session.tags` in the transcript response. Project moves in either direction leave no such entry. Watch for `ccr_session_tags_updated`, and for `claude_chat_tags_updated` on sessions that continue a chat.